**Q: I'm new to Claude Code. My first few `/code-review ultra` runs worked, and now it blocks the launch and mentions billing. What do I need to change?**

You have probably used your free runs. Beyond those, ultrareview (the research-preview cloud review behind `/code-review ultra`) always bills as usage credits, so your account or organization must have usage credits turned on before a paid review can launch. When they are off, Claude Code blocks the launch. If you can manage billing for your account, Claude Code also links you to the billing settings where usage credits can be turned on. To check or change the setting from inside Claude Code, run:

```text
/usage-credits
```